OAuth sign-in is the method to use when an MCP server needs a credential in the Claude for Microsoft 365 add-in. With sign-in through the Enterprise Admin Console, the add-in has no supported way to send a fixed key or token. The console refuses headers that look like credentials, such as `Authorization` or `X-API-Key`. It suggests a headers helper script in their place, but setting one removes the server from the add-in.